"Quick Probes" is step 6 of the Video SDK React Native runbook in the partner-built Zoom plugin, kept in the anthropics/knowledge-work-plugins repository. It lists three short tests for a Zoom Video SDK React Native app:

- Token issuance and the join flow succeed once end-to-end.
- Audio/video publish-subscribe operations complete with the expected callbacks.
- Leave/rejoin works without leaked listener or stream state.

Like the rest of the runbook, they are meant to be run before deep debugging.